"Test setup", along with later checks on an Enterprise Frontier Safeguards (EFS) bucket in Amazon S3, does three things. It reads the bucket's configuration, it tries the IAM roles, and it writes, reads and deletes one small test object under `verify/` or `safeguards-data/verify/`. Some of the role attempts are designed to be refused. The check for transcripts writes and then deletes an object of its own under `transcripts/test-setup/`.